`client.organization.workspaces` is the namespace under which the Anthropic SDKs expose the workspace endpoints of the Admin API, the interface for managing Claude Platform workspaces programmatically. Python code uses that exact spelling. Several languages write it in their own style: C# and Go use `client.Organization.Workspaces`, Java and Rust use `client.organization().workspaces()`, and PHP uses `$client->organization->workspaces`.